**Our internal IT help channel is full of questions that sit for hours. Can Claude Tag take the first pass on them?**

Yes. Claude Tag, which is Claude added to a channel as @Claude, can give every request in an IT help channel its first response, drawing on the IT knowledge base connected to that channel. That response takes one of two forms. When the team's policies cover the question, Claude answers from them. When the requester left out a detail, Claude asks for it. Most requests in an internal help channel need one of those two things before anything else, so a first response from the knowledge base covers what most posts are waiting for. Requests that need the owner's decision are filed as tickets for the owner.